**We provision everything from scripts. Is the Console wizard mandatory for AKS federation?**

*Our platform team dislikes click-through setup. The pods run Entra Workload Identity on Azure Kubernetes Service (AKS) and need to call Claude.*

It is optional. An AKS workload needs three Anthropic resources: a federation issuer for your Microsoft Entra tenant, a service account, and a federation rule that matches the token's claims. You can send their values to the Admin API instead of typing them into a form.

For a first manual run, open the Workload identity page in the Claude Console (`platform.claude.com/keys/workload-identity`), click **Connect workload**, and pick the **Microsoft Entra** tile. The wizard then registers the issuer, creates the service account, and creates the rule. Both routes take the same values.